**I assumed that only managers can take an issue to leadership under Anthropic's customer-escalation skill. True?**

No. In the customer-escalation skill of Anthropic's customer-support plugin, the Any → Leadership path is open to any tier, although it usually starts with L2 (senior support) or a manager. It goes to support leadership or the executive team. The triggers are a high-revenue customer threatening churn, an SLA (service level agreement) breach on a critical account, a needed cross-functional decision, a required exception to policy, or PR or legal risk. The escalation should include full business context, revenue at risk, what's been tried, the specific decision or action needed, and a deadline.